# Scoping worksheet: can the Compliance API fetch it?

Use this sheet when estimating an export project for a Claude Enterprise organization's claude.ai content. Each request gets a verdict.

**"A flat list of all chat files and artifacts."** *Not directly.* IDs have to be gathered from chat messages (`files`, `generated_files`, `artifacts`) and, for project-level uploads, from the project attachments endpoint. Only the artifacts that List code artifacts returns are listed independently.

**"A file uploaded to a project."** *Yes.* A `project_file` attachment's ID works with Download file content and Get file metadata, the pair that also serves IDs from a message's `files`.

**"A project's text document."** *Yes.* A `project_doc` attachment's ID goes to Get project document content for plain text, or to Get project document metadata.

**"A spreadsheet that Claude built with a tool."** *Yes.* Any ID in `generated_files` is accepted by Download a Claude-generated file and Get generated-file metadata.

**"A Claude Docs document with its history."** *Partly, in beta.* Find it in List code artifacts by `artifact_type` `claude_docs`; expect an empty `versions` list and a `null` `published_version_id`. `GET /v1/compliance/apps/code/artifacts/{artifact_id}/content?multi_file_format=zip` delivers the current text as a ZIP of Word (.docx) files, one for each tab holding text. Edit history, comments and uploaded files are left out.

**"Everything from a chat that continued in a cloud session."** *Partly.* Get chat messages omits files that Claude didn't give the user, a subagent's own tool calls, and any list of attempted network connections.

**"The tool calls of one subagent."** *Partly.* The chat has the delegation, the result, and the files and artifacts that the subagent created or sent. Its connector, web and other calls are in the remote session transcript, unlabeled as to subagent, and calls within a skill or nested subagent are not always returned.